The Zoom plugin's Video SDK iOS runbook, in the partner-built area of Anthropic's knowledge-work-plugins repository, has a step named "Confirm Required Credentials". It lists three things that a Zoom Video SDK iOS integration needs. The Video SDK app credentials, the SDK Key and Secret, are stored server-side. The session JWT token is generated by the backend. The session fields `sessionName`, `userName` and role type are resolved before the join.